A runbook is needed at a museum consortium whose organization has a Legacy Zero Data Retention (ZDR) arrangement. Its developer is adding safeguards to a catalog-description tool on Claude Platform on AWS and is unsure whether the bucket or the workspace comes first.

For Enterprise Frontier Safeguards (EFS, in beta) under Legacy ZDR, the bucket leads:

1. Add the bucket and check that it passes **Test setup**.
2. Read the steps for turning on EFS for a workspace.
3. Create the workspace on the Claude Console's Workspaces page, selecting the **Enterprise Frontier Safeguards** card and the bucket under both storage settings.
4. Optionally, create and register the consortium's own key, then attach it on the workspace's Data retention page. Attaching it is permanent.
5. Check the setup.

If the card or bucket can't be selected, or workspace creation doesn't finish, the developer contacts the Anthropic account team.